**Nested resources and their parent's IAM action**

Vault credentials, memories and environment work items all live beneath a parent resource in the Claude Platform on AWS API. AWS IAM authorizes their routes with actions in the `aws-external-anthropic` namespace, and the verb in the action name often differs from the operation that the caller performs on the child.

Vault credentials show the pattern plainly. Whether a caller creates, updates, archives or deletes a credential under `/v1/vaults/{id}/credentials`, the action evaluated is `UpdateVault`. A policy may deny `aws-external-anthropic:Create*`, `Delete*` or `Archive*` and credentials can still be added, removed and archived. Shutting every write route under `/v1/vaults` takes a deny on four actions: `CreateVault`, `UpdateVault`, `ArchiveVault` and `DeleteVault`.

Memories inside a memory store work alike. `CreateMemoryStore` and `DeleteMemoryStore` concern the store itself, while creating, updating or deleting a single memory maps to `UpdateMemoryStore`. Redaction of a memory version, `POST /v1/memory_stores/{id}/memory_versions/{id}/redact`, maps there too. As a result, a `Delete*` deny stops neither memory deletion nor redaction, and a `Create*` deny does not stop memory creation.

```text
DELETE /v1/vaults/{id}/credentials/{id}      -> UpdateVault
DELETE /v1/memory_stores/{id}/memories/{id}  -> UpdateMemoryStore
GET    /v1/environments/{id}/work/stats      -> GetEnvironment
GET    /v1/environments/{id}/work/poll       -> ProcessEnvironmentWork
```

Environment work items, the units of work that a self-hosted sandbox worker handles, follow the parent on the read side with one exception. `GetEnvironment` covers the environment record at `GET /v1/environments/{id}` and the reads at `/work`, `/work/{work_id}` and `/work/stats`. The poll route is also a GET, yet it requires `ProcessEnvironmentWork`, so the HTTP method alone does not reveal the action.